An automation at a seed-catalog Q&A service activates a client's bucket the instant a "setup done" message arrives. The next client, a nursery wholesaler, hosts its storage on Google Cloud, and the developer wonders whether the timing carries over from the AWS clients.

It doesn't. For a customer-held Google Cloud Storage bucket in Enterprise Frontier Safeguards (EFS) on Claude Platform, the platform waits 10 minutes after the customer confirms the setup so that the grants take effect. Then it clicks **Test setup** in the Claude Console, or activates the bucket with the Admin API as it would its own.

The Amazon S3 steps include no such wait, so the developer adds the delay to the Google Cloud branch only. For S3 clients, the Amazon S3 setup files can be read to review the file first.